**Q: When I budget for screenshots sent to Claude, I count each one as a flat fee regardless of how big it is. Is that right?**

No. Image input on Claude Platform, the feature called Vision, has a token cost that is tied to the image's resolution, so a single flat figure per screenshot won't give you an accurate budget. Two other constraints apply as well: Vision accepts a defined set of image formats, and images are subject to size limits. Before you estimate spend or build an upload path, check the formats, the size limits and the relationship between resolution and tokens at `https://platform.claude.com/docs/en/build-with-claude/vision.md`, which also has code examples.